**We deactivated an employee in our directory during leave, then reactivated him, but his Claude for Government account is still deactivated. Why, and how do I fix it?**

With directory provisioning connected, deactivating someone in the directory deactivates their linked Claude for Government account and releases its seat, unless provisioning refuses the deactivation. Reactivating them in the directory brings the account back only if a seat is free for them, so a lack of free seats would leave him deactivated. To fix it, first free a seat for him. Then deactivate him in your directory and reactivate him there again.